**Passing an object on the command line without quoting every key**

Hand-written JSON in a shell means double quotes around each key. When you call the Claude API through the `ant` CLI, you can skip them: `{id: claude-opus-5-6}` is a valid value for a structured field. This unquoted-key form is relaxed-YAML syntax, and `ant` takes it on structured flags, with strict JSON as the alternative.

```sh
ant beta:agents create --name "Research Agent" --model '{id: claude-opus-5-6}'
```

In this Managed Agents (beta) call, the name is a scalar field, so it needs no such syntax and goes straight into the flag `--name`.